# Postmortem exercise: a floor-plan assistant after the move from Claude Sonnet 4.5

This fictional review follows a Python service that sends floor-plan scans to the Messages API, asks for bounding boxes around rooms, and saves them through a tool. After the switch to Claude Sonnet 5.6, every request succeeded, yet four problems appeared.

## Finding 1: boxes landed in the wrong place
The rescaling code still held the Claude Sonnet 4.5 image limits. The lower limits can yield wrong coordinates with no error. The fix updated two constants:

```python
# Claude Sonnet 4.5 values were 1568 and 1568
MAX_LONG_EDGE_PX = 2576
MAX_VISUAL_TOKENS = 4784
```

## Finding 2: scans used more tokens
Claude Sonnet 5.6 allows 2,576 pixels on the long edge and 4,784 visual tokens per image. Claude Sonnet 4.6, Sonnet 4.5, Sonnet 4 and Haiku 4.5 allow 1,568 of each. The team's 2,000×1,500 scans consumed about 2.5 times as many tokens as before.

## Finding 3: room names were garbled
A handwritten routine unescaped the tool call arguments. Claude Sonnet 5.6 can escape them differently from Claude Sonnet 4.5, Sonnet 4 and Haiku 4.5, so the team adopted a standard JSON parser:

```python
import json

def parse_arguments(raw_json: str) -> dict:
    return json.loads(raw_json)
```

Teams coming from Claude Sonnet 4 have one more check: string values now keep trailing newlines, which matters for exact-match code.

## Finding 4: long sessions cost more
On Claude Sonnet 5.6, thinking from earlier turns remains in context and is billed as input, so lengthy conversations can be more expensive than on Claude Sonnet 4.5, Sonnet 4 or Haiku 4.5. The context window and output limit are larger than on those models as well.